An independent recruiter wants to share one lesson from a difficult hire on both LinkedIn and Twitter/X, and she wonders whether the same text suits both. The `content-creation` skill in Anthropic's marketing plugin (anthropics/knowledge-work-plugins on GitHub) treats them differently. For LinkedIn, it advises a professional but human tone with paragraph breaks for readability. It says personal stories and lessons perform well there, and it calls 1,300 characters the sweet spot before "see more". Her story fits that advice. For Twitter/X, the skill wants concise, punchy writing with strong opening words. A longer narrative like hers would go into a thread, a chain of connected posts, and the skill also advises engaging with replies. Following it, she writes two versions of the lesson.